**Q: Setting up Claude Code's self-hosted Agent Proxy on a Google Cloud VM. Which account reads Secret Manager, and what do I grant it?**

On a VM, the proxy reads Google Cloud Secret Manager as the VM's attached service account, unless a credential file names another identity. Two settings are needed:

1. Grant the identity the Secret Manager Secret Accessor role on those secrets alone.
2. Give the VM the `cloud-platform` scope.

Keep the grants that narrow. Any process on the VM can use that identity, not only the proxy. For `gcp-secretmanager:` material, meaning secrets file entries whose value comes from Secret Manager, grant the identity nothing else.